**`left_click`, `type` and `key` carry purchases and messages**

`left_click`, `type` and `key` are ordinary tools in the SDK computer toolset (beta, Python and TypeScript) that lets Claude operate a desktop. They are also how actions with real effects happen: completing a purchase or sending a message shows up as one of these calls and nothing more specific. Your approval callable, `confirm`, is handed the tool and its input but not the screen, so it can't read which button sits under the pointer. Base the list of tools that need approval on the applications Claude can reach on that desktop.